To tell Claude that a tool call failed, a handler used with the tool runner in Anthropic's Go SDK simply returns a Go `error`; no error result has to be assembled by hand.

```go
if input.City == "" {
	return anthropic.BetaToolResultBlockParamContentUnion{}, errors.New("city is required")
}
```

The runner forwards the error's message to Claude so that it can correct the call or take another route. That message arrives as a tool result flagged `is_error: true`.